The AI Meeting Assistant is Scenario 3 in the Zoom plugin's guide to high-level scenarios for Meeting SDK Linux. Its goal is real-time meeting analysis with AI, covering sentiment, action items and summaries. The architecture has four stages: a real-time audio stream, transcription by AssemblyAI, AI analysis by Anthropic, and identified actions. Each of the last three stages has a branch: transcription yields speaker diarization (labelling who spoke), the analysis yields sentiment analysis, and the identified actions lead to a generated summary.